**What's the approved way to write "X, running on Claude"?** Customers already know our bookkeeping agent as Tally. It now runs on Claude Managed Agents, and sales wants that visible on the product card.

Write "Tally Powered by Claude". The branding guidelines for Claude Managed Agents (beta) allow the pattern "{YourAgentName} Powered by Claude" for partners that have an existing agent name, and your name replaces the placeholder. Adding the line is your choice, since Claude branding is optional. If you do add it, keep "Claude Code" and "Claude Cowork" out of the wording, because partners may not use those names. The rest of the card should keep your own branding so that Tally doesn't appear to be an Anthropic product.